A travel startup hosts a Model Context Protocol (MCP) server for hotel availability at a public URL, where partners already call it. While adding Claude to the trip planner, a developer wonders whether some special relay has to be installed between Claude and that server.

No relay is needed. MCP tunnels, which give Claude a path to servers inside a private network, are for servers that can't have a public endpoint or can't accept inbound traffic from Anthropic's IP addresses. A server already reachable from the internet should be connected to directly.

There are three direct options:

- The Messages API MCP connector
- The Claude Managed Agents MCP connector
- A custom connector in claude.ai

The trip planner calls the Messages API, so the developer uses the Messages API MCP connector and skips the tunnel.